`platform_usage_report_claude_code_viewed` and `platform_usage_report_messages_viewed` are activity types in the Compliance API feed served by `GET /v1/compliance/activities`. The first indicates that the Claude Code usage report was viewed, and the second indicates that the messages usage report was viewed. Each record has an `actor` along with the optional fields `id`, `created_at`, `organization_id` and `organization_uuid`.